**Q: I want a progress bar for my Claude batch job. I assume the succeeded count ticks up one by one as requests finish?**

The example run in the Claude Cookbook's Message Batches API tutorial (October 8, 2024) didn't show that. A batch's `request_counts` holds five counters: `canceled`, `errored`, `expired`, `processing` and `succeeded`. The four-request example batch reported `processing=4, succeeded=0` on every poll while it was in progress, then `processing=0, succeeded=4` once it ended, with no values in between. You read the counters through the Anthropic Python SDK's beta namespace, with `batch_id` as your batch's ID:

```python
import anthropic

client = anthropic.Anthropic()
batch = client.beta.messages.batches.retrieve(batch_id)
counts = batch.request_counts
print(counts.succeeded, counts.errored, counts.processing, counts.canceled, counts.expired)
```